The trigger for server-side fallback is narrow: the Claude API (beta header `server-side-fallback-2026-07-01`) moves a request to a fallback model only after a safety classifier refuses it. Rate limit errors and overload errors are not refusals, so setting `fallbacks` does nothing for them. When either error is returned, retrying the request is the client's job.